A team behind a language-learning chat app switched their Claude Opus 5.6 calls to run only in the US. Their cost spreadsheet adds ten percent to output tokens alone, and the forecast keeps landing below the real bill.

The spreadsheet is missing three categories. On Claude 4.6 and later models, US-only inference costs 1.1x the standard rate for input tokens, output tokens, cache writes, and cache reads alike. The `inference_geo` parameter, which controls where inference runs, decides which price applies on the Claude API:

```python
import anthropic

client = anthropic.Anthropic()
response = client.messages.create(
    model="claude-opus-5-6",
    max_tokens=1024,
    inference_geo="us",
    messages=[{"role": "user", "content": "Correct this sentence: Yo es feliz."}],
)
```

This Python request is billed at 1.1x in every token category. With `inference_geo="global"`, where inference may run in any available geography, standard pricing applies.